A data analyst added a documentation helper to his Claude Code plugin, and now it steps in on almost every request, including ones another helper was built to handle.

An agent that triggers too often has two things worth checking, according to the agent triggering guide in the plugin-dev plugin (anthropics/claude-plugins-official). One is whether the trigger scenarios, the situations described as reasons to use the agent, are too generic or overlap with other agents. The other is whether `description:`, the YAML frontmatter field the harness uses for dispatch decisions, fails to say when NOT to use the agent.

The guide's remedy is to narrow the scenarios and, if needed, add a "Do not invoke when..." line to `description:`. The analyst starts by making each scenario specific, then adds the exclusion line if the overlap remains.